Anyone who wants to hear from the teams behind Claude can replay recorded conversations with them, along with keynotes and demos. All of these recordings were made in San Francisco at the 2026 edition of the developer conference that Anthropic runs. The conference is called Code w/ Claude, and the edition where the recording took place is Code w/ Claude 2026 San Francisco.